DoorDash's Claude Code rollout stemmed, in co-founder Andy Fang's account, from executive leadership support and from a partnership with IT, security and engineering. The aims were to give people access to tools as quickly as possible, to avoid being stringent on budgets to start with, and to optimize for letting people explore. When Boris Cherny of Anthropic said in their Office Hours conversation that security is not negotiable, Fang agreed. He said the security team stayed in the loop and kept its eyes on the types of tools that people were getting access to.